A legal operations engineer wants her company's software to trigger contract reviews by itself, while the employment lawyers simply want something they can set up without her help. Each of Anthropic's 12 legal practice-area plugins can be installed in Claude Cowork or Claude Code with a click, which serves the lawyers, and teams can layer on their own precedents and playbooks to customize the skills. Programmatic use is narrower. Only a subset is also available as cookbooks that can be deployed as Managed Agents in the Claude Platform: Commercial Legal, Corporate Legal, Litigation Legal, and Product Legal. Her contract reviews are covered by Commercial Legal, but Employment Legal was not in the subset that Anthropic named in its "Claude for the legal industry" release.